**Q: When the AI support agent can't solve something, who in our org can reach Anthropic's support team? I figured admins always can.**

Check before assuming so, because including admins automatically is itself a setting. The Claude Compliance API endpoint `GET /v1/compliance/organizations/{organization_id}/settings` returns two relevant booleans. `support_contacts_enabled` ("Message the Anthropic team") reports whether designated members can contact Anthropic's support team when the AI support agent cannot help. `support_contact_always_include_admins_owners` ("Always include admins and owners") reports whether admins and owners are automatically counted among the members who can make that contact. Read the first to learn whether the route is open to designated members, and the second to learn whether admins and owners join that group automatically.